**Q: My understanding is that the Data Analyst plugin's `/analyze` makes a chart for every answer. True?**

Not quite. The visualization step of the `/analyze` skill in Anthropic's Data Analyst plugin is titled "Visualize Where Helpful", and it applies when a chart would communicate results more effectively than a table. In that case Claude is told to use the `data-visualization` skill to select the right chart type. It then either generates a Python visualization or builds the chart into an HTML dashboard. The skill also instructs Claude to follow visualization best practices for clarity and accuracy.